**Booleans in the plist for Claude Desktop on 3P: string or `<true/>`?**

Either works. In a macOS plist or a Windows registry source, Claude Desktop on third-party (3P) accepts every configuration value as a string, booleans and arrays included. It also reads native booleans and integers: `<true/>`, `<false/>`, or `<integer>` in a profile, and `REG_DWORD` in the registry. The app's own export writes those native forms, so seeing them in an exported file is normal.

Two other sources follow a different convention. The Linux managed file, `/etc/claude-desktop/managed-settings.json`, and a response from a bootstrap server take JSON values.